Before approving a teammate's plugin, Sven wants a checklist for the scripts and prompts it runs automatically on Claude Code events.

These are hooks, and the hook-development skill in the plugin-dev plugin lists what to do with them. Use prompt-based hooks, which make LLM-driven decisions, for complex logic. Use `${CLAUDE_PLUGIN_ROOT}`, the plugin directory variable, for portability. Validate all inputs in command hooks, which run bash. Quote all bash variables, set appropriate timeouts, return structured JSON output, and test hooks thoroughly.

The skill also lists what to avoid: hardcoded paths, trusting user input without validation, long-running hooks, relying on hook execution order, modifying global state unpredictably, and logging sensitive information.

If Sven finds a hardcoded path to a script, the portable replacement looks like this:

```json
{
  "type": "command",
  "command": "bash ${CLAUDE_PLUGIN_ROOT}/scripts/validate.sh"
}
```